The `action` field says what changed on an `org_security_control_attestation_updated` activity, the Activity Feed record of a Security posture attestation change in Anthropic's Compliance API. It has five documented values. `attested` means that an attestation was recorded for a control that had none. `changed` means a save with another value, and `renewed` means a save with the same value. `cleared` means that a person cleared the attestation, and `lapsed` means that it ended automatically, not by a person.